Security engineer Yusuf repeats the same four comments on pull requests and wants Claude Code to apply them during endpoint work. A skill does this: a folder whose `SKILL.md` has frontmatter, between `---` lines, saying when it triggers, and a body saying what to do. Claude Academy's example lives at `.claude/skills/secure-api-review/SKILL.md`:

```markdown
---
name: secure-api-review
description: Apply the API security standard. Use whenever creating or
  modifying an external-facing endpoint, reviewing API code, or
  generating an OpenAPI spec.
---
# Secure API review
When you create or change an API endpoint:
1. Authentication: every endpoint requires the gateway JWT;
   no anonymous routes outside /health.
2. Input validation: validate request bodies against the OpenAPI
   schema and reject unknown fields.
3. Audit: every state-changing endpoint emits an audit event with
   actor, action, entity and timestamp.
4. Data classification: fields tagged pii in the schema must never
   appear in logs or error messages.
Run scripts/check-endpoints.sh and include its output in your summary.
```

The description lists three occasions for use, the numbered rules state the standard, and the last line has Claude run a script and report its output. Yusuf swaps in his own four rules. The skill is advisory, so nothing forces a session to comply.